A principal that is allowed to work with Safety Cases on Claude Platform on AWS gets that ability across all workspaces, which is the reason to grant it sparingly. The ability comes from the IAM actions for Safety Cases. Those actions alone are not enough to call the beta Safety Cases API, part of the Compliance API: the same IAM principal must also be allowed the two AWS STS actions required of every caller.